The skill-development skill in Anthropic's plugin-dev toolkit lists four things that skills provide to Claude. Specialized workflows are multi-step procedures for specific domains. Tool integrations are instructions for working with specific file formats or APIs. Domain expertise means company-specific knowledge, schemas and business logic. Bundled resources are the scripts, references and assets used for complex and repetitive tasks. The list appears in guidance aimed at people writing skills for Claude Code plugins.